**Does a deleted session still have its volume?**

A session deleted without being archived can leave its volume behind in a Kubernetes install of self-hosted Claude Managed Agents. Evidence shows up every 5 minutes in the log of the dispatcher, which manages sandbox pods, with the ID following `session_id`:

```bash
kubectl -n cma logs deployment/cma-dispatcher --since=6m \
  | grep "could not check the claim's session" | grep "403 Forbidden"
```

Two searches 5 minutes apart may both omit the session. In that case, query its Kubernetes object: `sandboxes` on GKE, `sandboxclaims` on other clusters. When nothing is listed, the volume no longer exists.

```bash
kubectl -n cma get sandboxclaims -l anthropic.com/session-id=<session-id>   # non-GKE
```